**Case notes: three differences in a Claude API tool loop, one of them a bug**

A developer logged the full JSON bodies of consecutive requests from a research agent that uses web search and prompt caching, then compared requests 7 and 8 and their `usage`. Three things looked suspicious.

**Finding A: `cache_control` sits on a different block.** The agent marks the last content block of the newest turn, so the breakpoint advances every request. Blocks marked earlier remain cache hits. Verdict: noise. Markers should be stripped before diffing.

**Finding B: a write where no marker was placed.** `usage.cache_creation`, which reports `cache_creation_input_tokens` by TTL, showed tokens under `ephemeral_5m_input_tokens` and none under `ephemeral_1h_input_tokens`. The turn had included a web search. On a request that already uses caching, server tools add a 5-minute write after their results automatically. Verdict: expected.

**Finding C: a text block vanished from an old user message.** With markers removed and the newly appended final turn set aside as a legitimate difference, this was the first divergence in the region both requests share, which makes it the invalidation point. The agent injected a reminder on each turn and deleted it on the next request:

```python
messages[reminder_index]["content"].pop()  # removes last turn's reminder
```

Verdict: the bug. The repair is to place the reminder as a text block after the `tool_result` blocks of the user message and never remove it, so earlier copies stay in the history. On models that support mid-conversation system messages, a system message with `clear_at: "next_user_message"`, left in the transcript, is another option behind the beta header `mid-conversation-system-clear-at-2026-08-21`.